# Stopping crash reports, analytics, and usage telemetry together

From Claude Desktop 20.24353.0 on, one key in a third-party (3P) deployment cuts off three flows to Anthropic: crash and error reports from the app and Claude Code, product analytics, and Claude Code's usage telemetry. That key is `disableEssentialTelemetry`, set to `true`.

Earlier versions need a second key, `disableNonessentialTelemetry`, at `true` before analytics and usage telemetry stop. Organizations that use the Claude API as their provider need that second key for another reason: without it, usage metrics that feed their own reports continue.